**Q: We can't write up every lookup we do, there just aren't enough hours. How does the customer-research skill decide what deserves a knowledge base entry?**

It lists five signs. According to the customer-research skill in Anthropic's customer-support plugin, research is worth documenting in the team knowledge base when the question has come up before or is likely to come up again, when compiling the research took significant effort, or when the answer required synthesizing multiple sources. The last two signs concern the nature of the answer: it corrects a common misunderstanding, or it involves nuance that is easy to get wrong. The aim is to capture that knowledge for future use once the research is complete.